**Q: Executor `claude-opus-5-6`. Need the full list of advisor IDs for a config allowlist.**

Nine IDs belong on it. For the advisor tool (beta), in which the executor model runs the task and calls on an advisor model for a plan or course correction, Claude Opus 5.6 (meant for long-running agentic coding and knowledge work) accepts:

```python
OPUS_5_6_ADVISORS = [
    "claude-mythos-5-2", "claude-fable-5-2",
    "claude-mythos-5-1", "claude-fable-5-1",
    "claude-mythos-5", "claude-fable-5",
    "claude-opus-5-6", "claude-opus-5-5", "claude-opus-5",
]
```

That Python list covers Mythos and Fable at 5.2, 5.1 and 5, plus Opus 5.6, 5.5 and 5. The two earlier Opus 5 releases are valid even though their version numbers are lower. Sonnet, Haiku and Opus 4.x models aren't accepted, and naming one as advisor produces a `400 invalid_request_error`.